**How do I enable Enterprise Frontier Safeguards on a workspace we already have?**

*We've been running a workspace on Claude Platform for a while. Can I switch EFS on there, or is it only offered for brand-new workspaces?*

Both routes exist. Enterprise Frontier Safeguards (EFS, in beta) can be turned on for an existing workspace other than the Default Workspace:

1. Open the Data retention page in the Claude Console (platform.claude.com/data-controls/retention).
2. At the top, change from **Organization** to your workspace.
3. Choose the **Enterprise Frontier Safeguards** card before anything else.
4. Pick your storage.
5. Pick your own encryption key, if you want one.
6. Save.

For a new workspace, go to the Workspaces page at platform.claude.com/settings/workspaces and choose the card, the storage and the optional key during creation.